# Anatomy of a custom slash command: performance-optimization.md

A custom slash command in Claude Code is a saved prompt, stored as a markdown file in the `.claude/commands/` directory and invoked by name. Anthropic's article "Using CLAUDE.md files: Customizing Claude Code for your codebase," dated November 25, 2025, gives a full example named `performance-optimization.md`. The file directs Claude to review code in seven areas: database and data access, algorithm efficiency, memory management, async and concurrency, network and I/O, frontend performance, and caching. The code under review arrives through the `$ARGUMENTS` placeholder, which closes the file:

````markdown
**Code to review:**
```
$ARGUMENTS
```
````

Each area has its own checklist. Under memory management, the command asks about memory leaks or retained references, whole datasets loaded when streaming is possible, excessive object instantiation in loops, large data structures held in memory unnecessarily, and missing garbage collection opportunities. Under async and concurrency, it names blocking I/O operations that should be async, sequential operations that could run in parallel, missing `Promise.all()` or concurrent execution patterns, synchronous file operations, and unoptimized worker thread usage.

The file also fixes the shape of the report. Every issue gets seven parts: **Issue** describes the problem; **Location** gives the file, function and line numbers; **Impact** rates severity as Critical, High, Medium or Low and explains the expected degradation; **Current Complexity** states time and space complexity where applicable; **Recommendation** gives a specific optimization strategy; **Code Example** shows an optimized version when possible; and **Expected Improvement** quantifies the gain if it is measurable. For code that is already well optimized, the command tells Claude to confirm that status, list the performance best practices that are properly implemented, and note any minor improvements still possible.